A product manager at a fitness studio is listing what instructors need in a live class on an iPad: to be seen and heard, to share content with the group, and to read typed questions. He wants to know whether one piece of guidance spans that whole list, along with getting people into the class.

The iOS Video SDK skill in the Zoom plugin, a partner-built Claude plugin in Anthropic's knowledge-work-plugins repository, covers both parts. The first is managing session state with tokenized join and event callbacks: the app enters a session by presenting a token, and it learns about participant and media events through delegates that it registers with the SDK. The second is supporting camera, mic, share and chat, plus advanced media flows, which the skill marks as optional. His list maps to camera and mic, share, and chat, and he can leave the advanced flows out.